**Q: My prospect's documents looked clean, so I figured the compliance step would skip the rewrite files if nothing needed fixing. Is that how it works in Claude for Financial Advisors?**

It doesn't work that way. In the prospect-intake skill of Anthropic's Claude for Financial Advisors plugin, a clean review still writes a redraft, so "nothing needed changing" is not a reason for that file to be missing. The /compliance review writes two files for each document it checks:

- Prospect Summary: `prospect-summary-compliance-analysis.md` and `prospect-summary-compliance-redraft.md`
- What-to-Expect Memo: `what-to-expect-compliance-analysis.md` and `what-to-expect-compliance-redraft.md`

Until both files exist for both documents, the skill treats the review as not having happened and the intake as not done. Claude is told to finish the review before handing anything back.